A headline act has just cancelled, and a concert-ticketing site's lineup digest is suddenly wrong. The agent that rebuilds the digest normally starts at midnight. One engineer suggests editing the timetable to two minutes from now and changing it back afterwards.

Claude Managed Agents (beta) has a direct operation for this. The digest job is a scheduled deployment, an agent tied to a recurring cron schedule, and RunDeployment triggers it immediately without any edit to the schedule:

```
POST /v1/deployments/{deployment_id}/run
anthropic-beta: managed-agents-2026-04-01
```

A run started this way has `trigger_context.type: "manual"`, which marks it as triggered by hand. It also works while the deployment is paused. Like a scheduled attempt, the manual attempt writes a `deployment_run` record holding either the new `session_id` or an `error.type`. Python and TypeScript code calls `client.beta.deployments.run`.